Rune runs operations for a small design agency and is writing Python MCP (Model Context Protocol) servers for Slack, GitHub and Asana. Sketching the tool lists, he sees that short labels like "send a message" or "list tasks" could apply to more than one service, and he worries the names will overlap.

The Python MCP Server Implementation Guide in Anthropic's mcp-builder skill addresses this under "Avoid Naming Conflicts". Its advice is to include the service context in each tool name to prevent overlaps. It gives three pairs:

- "slack_send_message" instead of just "send_message"
- "github_create_issue" instead of just "create_issue"
- "asana_list_tasks" instead of just "list_tasks"

In every example the service comes first and the action follows in snake_case. Rune can adopt all three names directly and prefix his remaining tools the same way.